**An upgrade request that wipes the tally**

Mei watches birds and has months of sightings counted in a tile on her iPhone. She is about to ask Claude to add tide times pulled from a website.

That request would cost her the counts. Her tile is a Home Screen widget made with Claude for iOS, in beta on the Pro, Max, and Ultra plans, and certain changes requested from Claude erase the data entered in a widget. Data is lost when the change adds a site or more access. It is also lost when the change removes a connected app, location, Claude, or content from a scheduled task or a chat.

Tide times from a website add a site, so Mei should record her totals before asking. She could also leave the tally alone and ask Claude for a second widget.